Input fields for a project, issue or sprint in the Canopy project management app are written once, in a Create schema, and the other two Zod variants are built from it. Updates use `.partial()`; issue and sprint updates also gain fields through `.extend()`. The full record adds an `id` and more, then picks up `createdAt` and `updatedAt`, both `z.string().datetime()`, by merging `TimestampFields`. This is the pattern of the Canopy build plan in Anthropic's archived `riv2025-long-horizon-coding-agent-demo` repository, shown here for sprints:

```typescript
export const UpdateSprintSchema = CreateSprintSchema.partial().extend({
  status: SprintStatus.optional(),
});

export const SprintSchema = CreateSprintSchema.extend({
  id: z.string().uuid(),
  status: SprintStatus.default('future'),
  completedAt: z.string().datetime().optional(),
  velocity: z.number().default(0),
}).merge(TimestampFields);
```